`SameSite=None` is the cookie setting that the Zoom plugin's quick start says is required for Zoom's embedded browser. The Hello World Zoom App applies it through the cookie-session package, setting `sameSite: 'none'` together with `secure: true`. The session's `maxAge` is `24 * 60 * 60 * 1000` milliseconds, which is 24 hours.

```javascript
// Cookie session - SameSite=None required for Zoom embedded browser
app.use(cookieSession({
  name: 'session',
  keys: [process.env.SESSION_SECRET],
  maxAge: 24 * 60 * 60 * 1000,
  sameSite: 'none',
  secure: true
}));
```